`allowedWorkspaceFolders`, the list of allowed folders in third-party (3P) Claude Desktop deployments, became stricter on Windows SSH hosts in v5.11492.0 (2026-11-12). From that version, sessions and Claude's file tools refused a junction or folder link inside an allowed folder when it leads outside the list. To keep using such a link, add the folder that it leads to.